**Claude Ship: key dates**

**June to September.** On Anthropic's Claude Code team, merged pull requests more than doubled over these months, and the share that was reverted dropped by more than 40%. Anthropic published these figures in the Claude Ship announcement, noting that Claude's review is one layer of a broader process on that team.

**November 23, 2026: beta launch.** Anthropic introduced Claude Ship. The product reviews pull requests, fixes them, and determines which are ready to merge using policies that each team writes for itself. Decisions about where it runs, and about which changes require a person, stay with the team. Of its three components, Code Review was already generally available, while PR Steward and Claude Approvals arrived as new agents in beta.

**November 23, 2026: the `/ship` rollout begins.** Starting the same day, the `/ship` command began reaching Claude Code and the desktop app. It lets a developer try Claude Ship on a pull request of their own: Claude pushes the change, opens and reviews the pull request, and works on feedback and failing checks. The developer's permissions and the repository's branch rules still set what can merge.

**January 15, 2027: credit claim deadline.** Alongside the launch, Anthropic offered at least $10,000 in Claude Ship credits to eligible Claude Enterprise organizations, subject to terms. This is the date by which the credits have to be claimed.

**Thirty days after claiming.** The period for using the credits is measured from the claim: an organization has 30 days from that point to spend them.